An application that references uploaded files, passes image or document links as input, or has Claude run code through a server-side tool uses capabilities that Google's own Claude offering lacks. Those capabilities are, by name, the Files API, URL sources, and the code execution tool. Web fetch and advisor, two other server-side tools, fall in the same unsupported group. The offering with these gaps is Claude Models on Google Cloud (Google managed), part of Agent Platform.